**Q: I'm new to this. My links that are supposed to open Zoom Phone sometimes work and sometimes don't. Which link prefixes are allowed, and what else could be wrong?**

Those prefixes are called URI schemes. The Phone troubleshooting guide in the Zoom Plugin, a partner-built Claude plugin in the anthropics/knowledge-work-plugins repository, names four valid ones:

```
callto:
tel:
zoomphonecall://
zoomphonesms://
```

For inconsistent URI launches, check that your link uses one of these. The guide also says to confirm that the client is installed and signed in, and that your code handles platform caveats. One caveat it calls out concerns Android, where it says the docs note no `zoomphonecall` or `tel` support because of system limitations.